A student making his first open-source contribution has changed the logic of one style check in the Anthropic SDK for Java. Before going further, he wants to confirm that the check's own tests still pass.

In the anthropics/anthropic-sdk-java repository, the custom rules for the detekt code checker live in the `anthropic-java-detekt-rules` module, and their unit tests run with this Gradle command:

```bash
./gradlew :anthropic-java-detekt-rules:test
```

The task path names that module's `test` task, and tests for the rules are written in `AnthropicRulesTest.kt`. The command is one of three used when iterating on a rule. The other two are `./scripts/detekt-baseline`, which regenerates the baseline files `config/detekt/baseline-*.xml` and should be run after editing rule code, and `./scripts/lint`, which runs ktfmt and detekt.